**Large windows are easy to advertise. What evidence did Anthropic give that Claude Opus 4.6 actually uses a million tokens well?**

Anthropic pointed to a benchmark result. In announcing general availability of 1M context, it reported that Claude Opus 4.6 scored 78.3% on MRCR v2, and it described that as the highest score among frontier models at the 1M-token context length. Anthropic's reason for citing the figure was close to your concern: "A million tokens of context only matters if the model can recall the right details and reason across them." The score and the ranking are Anthropic's claims as of that announcement, and they were given for Opus 4.6 specifically.